**`TaskStop` tool in the TypeScript Agent SDK**

`TaskStop` stops a running background task or shell by its ID. The ID goes in `task_id`. The `TaskStopInput` type still has a `shell_id` field, but it is deprecated, and `task_id` replaces it. As of Claude Code v2.1.198, `task_id` also accepts an agent-team teammate or a named background agent, identified by agent ID or by name.

```typescript
type TaskStopInput = {
  task_id?: string;
  shell_id?: string; // Deprecated: use task_id
};
```